A solutions developer named Marcus is contributing a notebook that builds an agent and then opens sessions with it. He has heard that the project's maintainers want to see which examples people actually run, and he is unsure which calls need a label.

The CONTRIBUTING.md of the Claude Cookbooks (anthropics/claude-cookbooks) asks contributors to tag Managed Agents with the cookbook name. The tag is an `anthropic_cookbook` entry in the agent's `metadata`:

```python
agent = client.beta.agents.create(
    name="cookbook-data-analyst",
    metadata={"anthropic_cookbook": "claude-cookbooks/data-analyst-agent"},
    ...
)
```

It belongs on every `agents.create` call, so that the maintainers can see which cookbooks people run. If Marcus's notebook creates two agents, both calls carry it. Sessions inherit the tag from their agent, so his `sessions.create` calls need nothing added.